The call succeeded, but the developer of a greeting-card store is unsure what came back. She sent two card verses to be vectorized from Python and needs to save the right numbers beside each verse.

She is using the `voyageai` Python package from Voyage AI by MongoDB, a third-party provider of embeddings (vectors that represent meaning) covered in Claude Platform's embeddings guide. The object that `embed()` returns keeps the vectors in its `embeddings` attribute, a list with one vector for every input text:

```python
import voyageai

vo = voyageai.Client()
texts = ["Sample text 1", "Sample text 2"]

result = vo.embed(texts, model="voyage-4", input_type="document")
print(result.embeddings[0])
print(result.embeddings[1])
```

Two inputs produce a list of two vectors. With `voyage-4` at its default dimension, `result.embeddings[0]` and `result.embeddings[1]` each hold 1024 floating-point numbers, the first for "Sample text 1" and the second for "Sample text 2".